**Am I right that the product and geography revenue charts in initiating-coverage use identical colors and gridlines?**

You are. Both revenue charts in Task 4 (Chart Generation) of the initiating-coverage skill, in Anthropic's anthropics/financial-services repository, color their four series with #1f77b4, #ff7f0e, #2ca02c and #d62728. They also share the same legend, grid and border code:

```python
ax.legend(loc='upper left', frameon=False, fontsize=10)
ax.grid(axis='y', alpha=0.3, linestyle='--')
ax.set_axisbelow(True)
ax.spines['top'].set_visible(False)
ax.spines['right'].set_visible(False)
```

The legend sits at upper left with no frame. Dashed gridlines follow the y-axis only, at `alpha=0.3`, and `ax.set_axisbelow(True)` draws them behind the data. The top and right spines, which are the border lines of the plot area, are hidden.